# Troubleshooting: the `/sandbox` panel in Claude Code shows only a Dependencies tab

**Symptom.** You type `/sandbox` in Claude Code to turn on Bash sandboxing, the feature that restricts where Claude's shell commands can write and connect. You can't find a sandbox mode to select, because **Dependencies** is the only tab in the panel.

**Cause.** A program that the sandbox needs is missing.

**Diagnosis.** Read the tab. It lists every required program and marks those that are absent. On Linux, for example, the list can show ripgrep, bubblewrap, socat and the seccomp filter, with bubblewrap marked as not installed next to the hint `apt install bubblewrap`.

**Fix.**

1. Install whatever is marked missing. Linux and WSL2 need bubblewrap and socat, and on Debian or Ubuntu this command covers both:

   ```bash
   sudo apt-get install bubblewrap socat
   ```

2. Restart Claude Code.
3. On Ubuntu, check whether the tab reports an AppArmor restriction. AppArmor can prevent bubblewrap from starting, so fix that restriction if it appears.

**What the working panel looks like.** With nothing missing, `/sandbox` has the tabs **Mode**, **Overrides** and **Config**. Three options appear under **Mode**, and a check mark identifies the active one:

- Sandbox commands, with auto-allow
- Sandbox commands, with regular permissions
- No sandbox

Press the down arrow to enter the list, move to a mode with the arrow keys, and press Enter. Claude Code then prints a line such as `✓ Sandbox enabled with regular bash permissions`.